**A single-slash path that lands at the filesystem root**

Someone used to Claude Code's Read and Edit permission rules may write `/path` expecting it to resolve inside the project, since those rules treat `/path` as project-relative and reserve `//path` for absolute locations. In the sandbox's path lists, the same entry is read from the filesystem root, just as `/tmp/build` is. The fix is to switch to `./path`, the project-relative form for `sandbox.filesystem` entries.